**Briefing: Claude's Max 20x plan becomes Ultra**

On October 30, 2026, Anthropic posted an entry in the Claude changelog under the headline "The Max 20x plan is now called Ultra." The Claude subscription plan that had carried the name Max 20x is called Ultra from that announcement onward.

*Existing subscribers.* Anyone on Max 20x moves to Ultra automatically. The move comes with no price change.

*Price.* Ultra costs $200 a month on the web.

*Weekly usage.* Anthropic states Ultra's allowance as a multiple of the usage in Claude's Pro plan. Ultra includes 10 times the Pro plan's usage every week. The number 20 in the old name is therefore not the figure that Anthropic gives for Ultra's weekly allowance; the figure is 10.

*Five-hour limit.* Whether this limit applies depends on the state of the account. A verified account on Ultra has no five-hour limit. An account that has not been verified yet is subject to a temporary limit.

*Caveat.* Anthropic adds that additional usage limits may apply to Ultra. The weekly multiple and the absence of a five-hour limit for verified accounts should both be read with that condition attached.